Someone who sees Claude Code stop a call needs to know which command it was, what happens next and where to look it over. Version 2.1.314 (October 30, 2026) put all three answers in the message: the command's name, a note that a retry by Claude is possible and gets checked again, and a pointer to `/permissions` for review. These are the blocked-call messages of auto mode.